Code that sends one shared `{"type": "disabled"}` thinking setting to several Claude models needs an exception for any model that thinks on every request. There, the Claude API responds to the setting with a 400 `invalid_request_error` and produces no answer. The exception should omit the `thinking` field entirely and set a lower effort level through `output_config.effort`. One model that requires this handling is Claude Mythos Preview, which always thinks.